A product manager at a small tax software firm is planning her roadmap. Her automated assistant handles quick lookups well but loses track on jobs with many steps, and she wonders what a larger company in her field wants from its next models.

Anthropic's July 8, 2026 article on Thomson Reuters gives one answer. Joel Hron, the company's CTO, and his team were eager to push the boundaries with Claude Fable 5 and future Claude models in three areas. The first was longer-horizon work. The second was better context management, meaning a model that keeps the thread across many steps and systems. The third was tool calling they could count on across the chain of tasks an agent runs. At Thomson Reuters a single agent has access to hundreds of company tools at once, so it needs dependable tool use to finish real work without stalling halfway.